**Two quick ones on reading a subagent's preview stream: when does my loop end, and can I reuse the text buffer from my session-stream reader?**

End the loop on `session.thread_status_idle`, and give the connection its own buffer. When you consume live previews from Claude Managed Agents thread streams (beta), run one accumulator per connection. An accumulator is the client-side state that collects the text deltas you opted into with `event_deltas[]`. A client reading the session stream plus three subagent streams keeps four accumulators.

When `session.thread_status_idle` arrives, leave the read loop and check the event's `stop_reason` as you would for the session-level idle event. The thread may be awaiting input, or it may have paused at the session's shared budget with `stop_reason: budget_reached`.